Before adopting someone else's Model Context Protocol (MCP) server, Amara likes to try it. She is a data engineer evaluating two published servers, one on npm for files and one on PyPI for Git repositories, and she was about to write a small client just to look at them.

The MCP Inspector can examine published servers directly. Amara passes the command that launches the server as the Inspector's arguments.

```bash
# npm package
npx -y @modelcontextprotocol/inspector npx @modelcontextprotocol/server-filesystem ~/Desktop

# PyPI package
npx @modelcontextprotocol/inspector uvx mcp-server-git --repository ~/code/mcp/servers.git
```

Neither line has a mode flag, so both open the default Web client. The arguments differ between the two: the filesystem server takes a plain path, while the Git server takes `--repository`. Every server requires different commands and arguments, so Amara always reads a server's own README first.